**What Claude's file transfers can send**

File transfers with connectors, Claude's beta feature for exchanging files with apps you have connected, send files but not folders. A photo you attach may be sent to the app as a smaller copy. When several files are too large together for one send, ask Claude to send them one at a time.